**Troubleshooting: a preserved-thinking replay reports zero dropped blocks**

*Symptom.* You replayed captured Claude API conversations with `drop_block_probe.py`, the script that resends requests in `drop_block` mode to see whether earlier `thinking` blocks still match the conversation recorded in their signatures. It found no breaks.

*First check.* Look at how many thinking blocks were replayed. A test slice (the set of captured conversations) that never sends a thinking block back scores perfectly and demonstrates nothing. The probe issues a warning for any conversation whose maximum replayed-thinking count is zero. Read that number before anything else, on every run.

*Why a request may hold no thinking.*

1. It is the opening request of its conversation, which has nothing earlier to replay.
2. The model uses adaptive thinking and answered a short turn without a thinking block. Claude Fable 5.1 at its default effort often does this, so a slice built from brief exchanges may have no thinking at all.
3. Your harness removes thinking before sending, which leaves the check with nothing to examine.

*Second check.* Confirm which model produced the capture. Blocks generated by a model without preserved thinking contain no conversation record, so replaying them cannot reveal a prefix break however much the harness edits history. The probe prints the model ids found in the capture; they should be the model you are targeting.

*Verdict.* Accept the zero when the slice replays thinking on most turns. On any other slice, treat it as a failed measurement and not as evidence about the harness.